**Claude stopped calling several tools at once in my agent. Where should I look first?**

Start with your conversation history. In Claude API tool use, the most common reason Claude isn't making parallel tool calls (several `tool_use` blocks in one response) when you expect them is incorrectly formatted tool results. A badly shaped history "teaches" Claude to avoid parallel calls.

The specific mistake to look for is sending each `tool_result` block, the block that carries a tool's output back to Claude, in its own user message. All results for one assistant turn belong together in a single user message. Print the `messages` array you send to the Messages API and inspect what follows each multi-call assistant turn. If the format is right, weak prompting is the next thing to check.